On Claude Team and Enterprise plans, a task started with the "Cowork" option has no access to one beta feature that does work elsewhere: computer use. Members on these plans can use it in Claude Code and in chats in the unified Claude experience, where Chat and Claude Cowork are combined. Two further conditions apply. The organization has to turn computer use on first, and certain compliance settings exclude it.